**Someone's leaving the company and I only have their email. What's the API sequence to take them out of Claude Enterprise and get the seat back?**

Start by finding their user ID through the Admin API. With the Python SDK:

```python
client = anthropic.Anthropic()

users = client.organization.users.list(email="departing@example.com")

for user in users:
    print(f"{user.id}: {user.email} ({user.role})")
```

Next, send `DELETE /v1/organizations/users/{user_id}` with the `id` you found. If the member held a seat, it goes back to the pool. The lookup needs the `read:members` scope and the removal needs `write:members`.

A person who was invited but never joined won't appear in the lookup. For them, list invites and withdraw the one with `pending` status. Members who hold administrative roles can't be removed through the API.